To save a few lines, the Java backend of a parking-garage app remembered the first verdict it saw for its gate-opening action and reused it for the rest of the session. Later, a gate opened on a request that should have been refused.

Claude Managed Agents (beta) reports a permission outcome on each custom tool call, and since the application runs custom tools itself, it has to read that outcome for every call, before executing anything. The field is `evaluated_permission`, which the Java SDK spells `evaluatedPermission`. PHP uses the same spelling, while C# and Go use `EvaluatedPermission`.

The fix is to drop the cached verdict and branch each time. On `allow`, run the tool and send the result. On `ask`, approve or deny first and run only if approved. On `deny`, skip the call. Calls that closed before running are skipped too.